Developers whose agents keep answering questions over the same slow-changing documents can have the corpus read a single time and serve later answers from a distilled copy. That copy is a knowledge wiki: plain markdown files held in a memory store of Claude Managed Agents, the agents Anthropic runs with server-side sessions and sandboxed tools. The tutorial showing this pattern is "Knowledge wiki with a dynamic workflow", found in the anthropics/claude-quickstarts repository on GitHub under the folder `managed-agents/knowledge-wiki`.